The term interleaved thinking, in the Claude API, describes thinking that happens between tool calls. It lets Claude reason about each tool result before taking the next step. How a request gets it depends on the thinking mode. Adaptive thinking (`thinking: {"type": "adaptive"}`), which Claude Opus 5.6 always uses, interleaves automatically. Manual extended thinking (`type: "enabled"`) needs the `interleaved-thinking-2025-05-14` beta header, which works on Claude Sonnet 4.6 (deprecated there), Claude Opus 4.5, Claude Sonnet 4.5 and Claude Haiku 4.5.